Ramp, a financial operations platform, was building specialized incident management tools at the time of Anthropic's customer story about it. The tools connect Claude Code to Ramp's observability stack, such as Datadog and Sentry. Claude Code integrates with Model Context Protocol (MCP) servers to autonomously aggregate logs, error reports and system metrics when incidents occur, so that engineers quickly get consolidated, relevant information.